If rendering and state fall out of step in a Zoom Video SDK Unity app, two practices address the mismatch. The state of the Unity scene should be kept in sync with the events coming from the SDK, and participant objects should be reset when a leave/rejoin transition happens. The Zoom plugin for Claude, in Anthropic's `knowledge-work-plugins` repository, recommends both in the Unity troubleshooting guide of its Video SDK skill, a document titled "Unity Common Issues".